Finding companies similar to a known one means turning that company's traits into filters. Five traits are used: industry, employee range, tech stack, funding stage and geography. Claude offers them as proposed criteria and waits for the user to confirm which matter before searching. The traits come from a lookup in Common Room, then from Prospector if the company is absent there, with web search held back until Prospector comes up empty. The Common Room plugin's prospect skill calls this a lookalike search and applies it to requests phrased as "find companies like [X]".